**Worked example: a quarterly prep for a long-standing household**

Suppose an advisor runs the `/pre-meeting` skill from the Claude for Financial Advisors plugin for the Harringtons, with a quarterly timeframe, and the firm has Wealth.com as its estate platform, Zocks as its meeting-intelligence tool, and a CRM connected. The skill's instructions play out as follows.

From Wealth.com, Claude requests the look-back report for the most recent filed tax year. The quarterly window has no effect on that choice. The report supplies the tax year, filing status, AGI, taxable income, federal and state tax, capital gains, dividends, deductions, and both the federal and state bracket tables. The document inventory is handled differently: only documents uploaded during the review window are pulled, each listed with its type and dates.

From Zocks, Claude resolves the Harringtons' contacts and lists their past meetings. Under the summary-first default it pulls summaries for the last 1-2 meetings. If a fuller extraction across more meetings looks useful, Claude asks the advisor first, because that pass is deeper and slower. A household with a long history can return dozens of results, many repeating nearly the same household and financial details, so Claude folds them into one current picture rather than listing every copy. The skill calls this "fan out, then dedupe."

Suppose one summary shows a Roth conversion analysis as an unresolved action item, while the CRM tracks the same analysis as a resolved task. The "one item, one row" rule applies: the prep doc shows a single line with the CRM's status, not two entries that disagree.